Fixing one wrong number in a finished animation doesn't have to disturb anything else. The same goes for swapping a word or adjusting the timing: only that detail changes, and everything around it is kept. This works because the animation is code that Claude wrote. The behavior belongs to Claude Motion, the animation feature available in beta to Team and Enterprise plans.